# Design note: a session sidebar for a TypeScript Agent SDK coding tool

The sidebar has three panels, each fed by one TypeScript Agent SDK type.

## Rewind panel

The panel renders `RewindFilesResult`, the outcome of a `rewindFiles()` operation. Only `canRewind` is guaranteed, so every other field needs a fallback. `error` is a string, `filesChanged` is an array of strings, and `insertions`, `deletions` and `skippedLinks` are numbers.

```typescript
function describeRewind(r: RewindFilesResult): string {
  if (!r.canRewind) return r.error ?? "Cannot rewind";
  const files = r.filesChanged?.length ?? 0;
  const text = `${files} files, +${r.insertions ?? 0} -${r.deletions ?? 0}`;
  return r.skippedLinks ? `${text}, ${r.skippedLinks} skipped` : text;
}
```

The skipped count is displayed because the rewind passed over those tracked paths, symlinks for instance, for link safety. `skippedLinks` requires Claude Code v2.1.216 or later.

## Status panel

`SDKStatusMessage` drives this panel. The app selects it by `type: "system"` together with `subtype: "status"`. Its `status` takes two values, `"compacting"` and `null`, and the panel shows its compaction indicator for the first. Three optional fields fill in detail: `permissionMode`, `compact_result` (which is `"success"` or `"failed"`) and the `compact_error` string. The panel prints `compact_error` whenever it is present.

## Tool activity panel

For a digest of tool usage in the conversation, the panel uses `SDKToolUseSummaryMessage`. Its discriminator is `type: "tool_use_summary"`, and it has no `subtype`. The `summary` string becomes the panel text, and the panel keeps the `preceding_tool_use_ids` string array alongside it.